**Recognizing an eligibility list response**

A Claude API response body with `type` set to `"eligibility_list"` describes one version of an eligibility list. In the example 200 response, an `id` starting with `elst_` sits beside a `created_at` timestamp of `"2026-11-20T17:00:00Z"`, a `policy` value of `"efs_edc_20261119"`, and a `file` object. Such a body comes back when a platform approved by Anthropic successfully calls the beta Get Eligibility List endpoint. The object's type name is `BetaEligibilityList`.